Short on time, a contractor named Ravi notices that every request to his MCP server already arrives with the client's token. He considers forwarding that token to the customer-records service that one of his tools calls.

That shortcut is token passthrough, meaning that the server uses the MCP client's credentials for a third-party service, and the Model Context Protocol (MCP) forbids it. The 2026-07-28 specification says that an MCP server MUST NOT use the client's credentials for the third-party service. Instead, the user MUST authorize the MCP server directly, in an interaction that happens outside the MCP protocol and does not involve the MCP client.

Ravi starts that interaction with URL mode elicitation: his server sends an `elicitation/create` request with `mode: "url"`, a `message` and a `url` that begins the authorization flow. URL mode first appeared in `2025-11-25` and may change.